Two different gaps can leave a custom tool call unanswered on a self-hosted sandbox in the Claude Managed Agents beta. You may not yet have given the tool confirmation that the call needs, or the tool may have no worker or client serving it. Both gaps look the same from the outside, so the session state alone does not separate them: the session is `idle`, and its stop reason is `requires_action`.